**Won't a version lock leave developers stranded? If Claude Code refuses to start, how are they supposed to fix it?**

They aren't stranded. Three commands remain available when the installed version falls outside what managed settings allow: `claude update`, `claude install` and `claude doctor`.

That holds in both directions. The commands run when Claude Code is newer than the ceiling set by `requiredMaximumVersion`, and they run when it is older than the floor set by `requiredMinimumVersion`. Those two managed settings (Claude Code v2.1.163 or later) make Claude Code exit at startup on a disallowed version and point the user to the organization's approved install or update method. The three commands stay usable so that users can recover.